The Anthropic webinar "From Claude Code to an AI-native SDLC", offered on demand, teaches engineering organizations how to find their real bottleneck. Its method is to take one change and map it from idea to production. SDLC in the title refers to the software development lifecycle, and the session features Louis Claxton and Reshmi Krishna of Anthropic sharing the path that the Applied AI team follows with enterprise engineering organizations.